**Interactive mode and automation mode in Claude Code Action: a comparison**

Claude Code Action, referenced in GitHub workflows as `anthropics/claude-code-action@v1`, has two modes of operation and picks between them automatically from its configuration. The deciding factor is whether the workflow supplies a `prompt` input.

| | Interactive mode | Automation mode |
|---|---|---|
| Configuration | No `prompt` input | `prompt` input provided |
| What starts the work | An @claude mention | Executes immediately, with no mention needed |
| Tracking comments | Created, with progress indicators | Not created by default in v1 |

Automation mode is also called agent mode. Its lack of tracking comments in v1 is intentional: the aim is to reduce noise in automated workflows. A workflow that does need progress tracking can request it with the input parameter `track_progress: true`.

The action's custom automations guide lists the GitHub events it supports:

- `pull_request` or `pull_request_target`, when PRs are opened or synchronized
- `issue_comment`, when comments are created on issues or PRs
- `pull_request_comment`, when comments are made on PR diffs
- `issues`, when issues are opened or assigned
- `pull_request_review`, when PR reviews are submitted
- `pull_request_review_comment`, when comments are made on PR reviews
- `repository_dispatch`, for custom events triggered via API
- `workflow_dispatch`, for manual workflow triggers, which the guide marks as "coming soon"

A maintainer who wants a task carried out whenever one of these events fires writes a `prompt`. Leaving the `prompt` out gives an assistant that waits until someone mentions @claude and then reports its progress in a tracking comment.